An internal dashboard at a fintech startup shows exactly 20 federated access rules for Claude, yet Dmitri knows his team has created about sixty. The suspiciously round number is the clue.

Twenty is the default page size of List Federation Rules, the Claude API endpoint at `GET /v1/organizations/federation_rules`. The optional `limit` query parameter sets how many results come back per page, and it accepts values from a minimum of 1 to a maximum of 100. Dmitri raises it:

```
GET /v1/organizations/federation_rules?limit=100
```

His sixty rules now fit on one page. If the organization grows past 100 rules, `limit` can go no higher, and the dashboard will need to pass the response's `next_page` value as the `page` parameter to fetch the rest. The call needs an `org:admin` OAuth access token, not an Admin API key.